**Where Claude Desktop looks for other OpenSSH tools after pinning**

To have Claude Desktop use `ssh-keygen` and `ssh-add` from the same installation as a pinned `ssh`, keep them in that program's directory, which the app prefers. When a tool is absent there, the fallback differs. For `ssh-add`, the operating system's own OpenSSH is used, or else the `PATH`. For `ssh-keygen`, the user's `PATH` is used. The preferred directory is the one holding the program named in `sshClientPath`, available in Claude Desktop 1.46388.1 or later.